A bike-share operator's nightly pipeline sometimes hangs between its station usage report and its repair schedule. The Python code advances only when the first report passes grading, and waits forever otherwise.

Each stage is an outcome in Claude Managed Agents (beta): a rubric-graded goal sent with `user.define_outcome`. The grader's verdict arrives in the `result` field of `span.outcome_evaluation_end`, and four values are terminal, meaning that a new outcome may be chained after them:

```python
TERMINAL = {"satisfied", "max_iterations_reached", "failed", "interrupted"}
```

`satisfied` is the pass. `max_iterations_reached` means no further grader cycles, though the agent may run one final revision before going idle. `failed` means the rubric fundamentally doesn't match the task, and `interrupted` follows a `user.interrupt`. The remaining value, `needs_revision`, is not terminal, since the agent starts another iteration. The pipeline should react to all four terminal values and decide for each whether the repair schedule is still worth requesting.